**The MCP authorization example servers (protocol version 2026-07-28)**

The example servers for Model Context Protocol (MCP) authorization, written in TypeScript, Python and C#, each protect an MCP server with a single tool named `add`. Every one of them runs at `http://localhost:3000/mcp`. A client gets through only with a JWT access token that is signed with RS256 and carries the `mcp:tools` scope, where a scope is a named permission granted by the authorization server. In TypeScript, the tool is registered like this:

```typescript
server.registerTool(
  "add",
  {
    description: "Add two numbers together",
    inputSchema: z.object({ a: z.number(), b: z.number() }),
  },
  async ({ a, b }) => ({
    content: [{ type: "text", text: String(a + b) }],
  }),
);
```